A marketing manager who just changed employers wants to speak her prompts aloud, have Claude carry work from Excel into PowerPoint, and find icons for her slides. None of these options shows up on her new laptop.

Her new company deploys the Claude for M365 add-ins through Google Cloud Vertex AI, without individual Claude accounts. On third-party platforms, meaning Amazon Bedrock, Google Cloud Vertex AI, Microsoft Foundry, or an LLM gateway, these features aren't available:

- Dictation
- Working across apps
- Icon search in PowerPoint

Connectors, which link Claude to MCP servers, are also limited to the servers that her admin configures. The IT admin selects the connection path during deployment, so if she needs these features, she should ask her admin about signing in with a Claude account instead.